**What the MCP Gateway does in MCP Tunnels**

*I get why cloudflared is there, since it's Cloudflare's tunnel agent. But what's this second piece from Anthropic for? We have three internal MCP servers, and I can't see how a request finds the right one.*

That second piece is the MCP Gateway, and routing is one of its three jobs in MCP Tunnels (private beta), which links Claude to MCP servers in a private network.

First, the gateway terminates the inner TLS layer, the encryption that runs end to end from Anthropic's backend to your side. Second, it validates upstream IPs to help prevent SSRF, meaning request forgery attacks. Third, it looks at each request's subdomain and sends the request to the matching MCP server, which is how your three servers are told apart.